Hiro administers his company's revenue tools and builds reports on meetings and feedback. He needs to know exactly how calls logged through Claude are categorized in Common Room.

After a call, the call-prep skill in the Common Room plugin proposes an activity per external attendee, created with `commonroom_create_object`. The activity type depends on what happened:

- demo: `UserInputAttendedDemoAdded`
- other meeting: `UserInputAttendedMeetingAdded`
- next meeting booked: `UserInputBookedMeetingAdded`
- product feedback: `UserInputProvidedProductFeedbackAdded`
- feature request: `UserInputSubmittedFeatureRequestAdded`

The body of each activity is one or two sentences drawn from the call's transcript, recording or the seller's notes. The `occurredAt` value is the meeting time, so Hiro's reports date the activity to when the meeting took place. These are proposals, and Claude writes them only after the seller approves.